A developer building a spreadsheet assistant switched a `fill_rows` tool to unbuffered delivery so that rows appear sooner. Now the service occasionally crashes with a JSON parse error when it reads the arguments Claude wrote.

This follows from how fine-grained tool streaming works on the Claude API. When a tool has `eager_input_streaming` set to `true`, the API neither buffers nor validates that tool's input before streaming it, so the client might receive partial or invalid JSON.

The fix has two parts: accumulate the fragments into one string, and guard the parse. Each `input_json_delta` event carries a `partial_json` string fragment. The developer starts an empty string when the `tool_use` block opens with `content_block_start`, appends every fragment, and parses at `content_block_stop` with error handling around the parse. A malformed input then becomes a handled case, and the spreadsheet service keeps running.